# Worked Example: One Authorization Code Flow from the MCP Client's Side

Consider a desktop Model Context Protocol (MCP) client that connects to several MCP servers and deals with more than one authorization server. It follows authorization specification version 2026-07-28. A user now connects a task-tracking MCP server.

**Before starting.** The client verifies that the authorization server supports PKCE, which it MUST do before proceeding. It then creates a secret verifier-challenge pair, implementing PKCE per OAuth 2.1 Section 7.5.2. Being technically capable of the `S256` code challenge method, it MUST use that method under OAuth 2.1 Section 4.1.1.

**The authorization request.** The client includes the `resource` parameter, which is mandatory. This is the RFC 8707 Resource Indicators mechanism, and it binds the token to its intended audience when the authorization server supports the capability. The client also sends a state parameter, as it SHOULD, and remembers the original value.

**The response.** An authorization code comes back. The client compares the returned state with the original and would discard the result if the state were missing or different.

Working with several authorization servers adds a hazard at this point. An attacker in control of one of them may attempt a mix-up attack (RFC 9207 Section 1), getting the client to send it a code or token that a different, honest server issued. The client applies the required mitigation, which the MCP specification gives under Authorization Response Validation.

**The token request.** The `resource` parameter MUST appear here as well. Because of the verifier-challenge pair, only the original requestor can exchange the code for tokens, which is how PKCE helps against code interception and injection.